# How to install and launch the Claude Agent SDK Excel Demo

These steps get Anthropic's Excel Demo, an Electron desktop app in which Claude creates and analyzes spreadsheets through the Claude Agent SDK, running on your own machine. Keep it on that machine: the demo is meant for local development only, not for production deployment or use at scale.

**1. Check the prerequisites.**

- Node.js 18+ or Bun. Either runtime works.
- An Anthropic API key, available from console.anthropic.com.
- Python 3.9+, which the Python agent examples need.
- LibreOffice, which is optional and is used for formula recalculation.

**2. Clone the repository and enter the demo folder.**

```bash
git clone https://github.com/anthropics/sdk-demos.git
cd sdk-demos/excel-demo
```

**3. Install the dependencies.**

```bash
npm install
# or bun install
```

**4. Provide the API key.** You have two ways to do this. You can set the `ANTHROPIC_API_KEY` environment variable before launching, or you can let the application prompt you for the key on its first run.

**5. Start the Electron application.**

```bash
npm start
# or bun start
```

Bun users substitute `bun install` in step 3 and `bun start` in step 5, and the remaining steps stay the same. Python does not appear in any of the commands above, because it is the prerequisite for the example scripts in the `agent/` folder, which have a setup procedure of their own.